Some community pages in the Model Context Protocol (MCP) project are under someone else's control: those assigned to an owner in another part of the project, and the charter pages of Working Groups and Interest Groups, which are gated to Core Maintainers through CODEOWNERS. Edits to them call for close collaboration with that owner. This limit applies to the Governance Working Group, which can put forward a change to such a page but cannot land it.